**Frequently asked questions before adopting async tools**

*What do async tools change?* An ordinary tool call on the Messages API gets one result, and the conversation stops until that result arrives. An async call gets more than one result, so Claude can call other tools or reply to the user while a job that takes minutes finishes.

*What must my application send?* Two things are required. It lists the wait tool in `tools`, which is the tool that Claude calls when it has nothing to do or say until a result arrives. It also replies to the slow call with a `tool_result` block carrying `status: "running"`.

*Is the feature limited to the Claude API?* No. It is also offered on Amazon Bedrock, Claude Platform on AWS, Claude Models on Google Cloud (both Anthropic managed and Google managed), and Microsoft Foundry (both hosted on Anthropic and hosted on Azure). Amazon Bedrock (bedrock-runtime) has it too, but only through InvokeModel, never Converse, and not in AWS GovCloud.

*Does every Claude model support it?* Only select models do, and each platform's set can differ.

*Can my program find out without trying a request?* On the Claude API it can. The Models API reports `capabilities.async_tools.supported` for a model, and your code can read that value first.

*Is it eligible for zero data retention (ZDR)?* Yes, subject to the restrictions that apply to Covered Models. Async tools store nothing of their own when no message thread is involved. A message thread, however, isn't ZDR eligible.

*Does ZDR eligibility imply HIPAA eligibility?* It doesn't. Async tools are not eligible for HIPAA.